**Q: Our system does group accounts into its own households. My guess is that Claude for Financial Advisors can use that grouping to suggest accounts but still checks with me. Have I got that right?**

You have. The plugin's account-only systems rules say: "A household grouping is a hint, not an answer." Some systems group accounts into households of their own, and Claude may draw on that in a limited way. If an account sits in the same group as one you confirmed, it can go on the list as a candidate, labeled with that grouping. Being in the group does not make it part of the household. You, as the advisor, still say which accounts belong, and the read of the system covers exactly the accounts you confirm.